Aisha runs tooling for a property-management firm. One reusable instruction on her MCP (Model Context Protocol) server has to work for any building report, and her workaround so far has been a separate copy of the text for each report.

One MCP prompt with a parameter does the job. When a prompt function is defined on an MCP server, any parameters it has become interpolation variables, meaning slots that get filled with values at request time. The values come from the arguments dictionary, typed `dict[str, str]`, that the Python client passes to `get_prompt`:

```python
async def get_prompt(self, prompt_name, args: dict[str, str]):
    result = await self.session().get_prompt(prompt_name, args)
    return result.messages
```

If Aisha's prompt function has a `doc_id` parameter, `args` carries a `doc_id` entry with the chosen report's identifier, and the duplicated copies can go.